**Code review: deciding when a Claude Managed Agents worker may exit (Python)**

A background worker reads a session's events as dictionaries and shuts down when this function returns true:

```python
def finished(event):
    return event["type"].endswith("_idle")
```

**Comment 1: the suffix matches too much.** `session.status_idle` describes the session, while `session.thread_status_idle` describes one thread. Both carry `stop_reason`. In a multiagent session, where thread status events mostly occur, an idle subagent would stop this worker early. The sibling events are `session.thread_status_running`, `session.thread_status_rescheduled` and `session.thread_status_terminated`.

**Comment 2: idle is not proof of completion.** The agent may be ready for a new `user.message`, but it can also be blocked on a `user.tool_confirmation` or a `user.custom_tool_result`. Exiting then leaves the call unanswered. With async tools, a call can wait on the worker with no idle event at all, so pending calls need their own tracking.

**Comment 3: a budget pause would be recorded as success.** At the cap the session emits `session.status_idle`, and the primary thread emits `session.thread_status_idle` even with a single agent. Do not send `user.interrupt` as cleanup there. It is accepted, ignored and never listed among the events.

**Comment 4: other statuses are unhandled.** `session.status_running` means active work. `session.status_rescheduled` follows a retryable error and means the orchestration system can pick the session up, so keep listening. `session.status_terminated` is the irreversible end, on completion or on error, and the current code misses it.

Suggested replacement, with session idle events routed to a handler that inspects `stop_reason`:

```python
def finished(event):
    return event["type"] == "session.status_terminated"
```